`monitorEncoder()` tracks MP4 conversion in the Zoom plugin's Windows local recording example. It sets `encoderHasStarted` when it sees `zTscoder.exe`, Zoom's encoder process, running. It sets `encoderFinished` and treats the recording as ready only when the encoder has started and is no longer running. At that point the file can be uploaded or moved.

```cpp
bool encoderHasStarted = false;
bool encoderFinished = false;

void monitorEncoder() {
    const std::wstring encoderProcess = L"zTscoder.exe";
    
    // Check if encoder started
    if (IsProcessRunning(encoderProcess)) {
        encoderHasStarted = true;
        std::cout << "Encoder is running..." << std::endl;
    }
    
    // Check if encoder finished
    if (encoderHasStarted && !IsProcessRunning(encoderProcess)) {
        encoderFinished = true;
        std::cout << "Encoder finished - recording ready" << std::endl;
        
        // Now you can upload/move the recording file
        uploadRecording();
    }
}
```